Finding B2B (business-to-business) leads, enriching them and validating them can be done from within Claude using a plugin from the Claude marketplace. Four features cover the work: Company Lookalike for similar companies, People Search for decision-makers, Email Finder for work emails, and Email Validation for checking existing addresses. The plugin that bundles these four features is called Enrichley.